Long agent runs tend to need two things that clash with the append-only history demanded by the prefix check on Claude Fable 5.2: a shorter history and a different set of tools. Each need has a beta feature, with model and platform availability defined per feature. To alter the tool set without touching `tools`, put the addition or removal in a `role: "system"` message, known as a mid-conversation tool change. To swap older turns for a summary when you decide, send `compact-2026-09-04`, the header for compaction on demand.